`sessionId(...)` on `ResourceDeleteParams.builder()` is where the session ID goes when Anthropic Java SDK code detaches a resource from a Managed Agents session. The session ID does not take the first position in this call. That first argument of the beta method `client.beta().sessions().resources().delete(...)` is the resource's own ID, the value with the `sesrsc_` prefix that `resource.id()` returns after a resource has been added.

```java
import com.anthropic.models.beta.sessions.resources.ResourceDeleteParams;

client.beta().sessions().resources().delete(resource.id(), ResourceDeleteParams.builder()
    .sessionId(session.id())
    .build());
```